`after_id` is the cursor parameter for a backfill of the Compliance API Activity Feed. Persist `last_id` from a response and send it as `after_id` on the next request:

```text
GET /v1/compliance/activities?after_id={last_id}&limit=5000
```

The walk runs opposite to an incremental read, which passes `first_id` as `before_id` to retrieve activities newer than the cursor. Both cursor values are opaque strings that must not be parsed.